`RawContentBlockDeltaEvent` is the first of two `instanceof` checks used to print text from a Claude API stream in the Anthropic PHP SDK. It is tested against the event itself. The second check tests the event's `delta` property against `TextDelta`, the class for a fragment of text. Both classes come from `Anthropic\Messages`. A stream opened on `->beta->messages` is checked against the `Beta`-prefixed classes in `Anthropic\Beta\Messages` instead.

```php
if ($event instanceof RawContentBlockDeltaEvent && $event->delta instanceof TextDelta) {
    echo $event->delta->text;
}
```